The team figures in Luis's chargeback sheet add up to more tokens than the whole company used, and accounting has sent it back. Luis built it from the legacy Claude Enterprise endpoint `GET /v1/organizations/analytics/usage_report`, using a `read:analytics` API key and `group_by[]=rbac_group_id`, which breaks usage out by RBAC group (team).

This grouping uses any-membership semantics. A user who belongs to several groups contributes their full usage to each of those groups' rows, so the named-group rows overlap and their sum can exceed the organization total. For the true total, Luis runs the same query without `group_by[]`:

```bash
curl -G https://api.anthropic.com/v1/organizations/analytics/usage_report \
    -H "Authorization: Bearer $ANTHROPIC_API_KEY" \
    -d 'starting_at=2026-09-01T00:00:00Z'
```

New integrations should use `GET /v1/organizations/analytics/usage` in the Usage and Cost Analytics API.